**Seven values that index an open inquiry**

So that a stale check never brings back a declined inquiry, Anthropic's claude-for-manufacturing plugin ends each open inquiry's index line with `bid_decision_state`. Six values precede it, separated by pipes and in this sequence: the RFQ reference, the customer, the file on the page, `paused_at_step`, `waiting_on` and `stale_after`, written as an ISO date. Once the inquiry is quoted, declined or withdrawn, its line is dated and moved to `## Closed`. Until then it sits in the `## Open inquiries` block of the private Open work page.